A fleet manager at an engineering firm installs the AWS command-line tool in a custom directory that isn't on users' PATH. Her first idea is a login script that edits PATH on each machine so the desktop app can find it.

Claude Desktop on 3P, the app running on a third-party inference provider, lets her state the location directly. `inferenceBedrockAwsCliPath`, labeled **AWS CLI path**, is a string setting that takes the absolute path to the `aws` executable, such as `/opt/tools/bin/aws`. When it is left unset, the executable is found on PATH. The key has been available since version 1.13576.0, so her devices need that version or later.

If her firm uses the Bedrock Mantle provider, she can skip the step: Mantle ignores `inferenceBedrockAwsCliPath` and needs no AWS CLI on the device.